Baking a new Linux machine image for a comic-book lettering assistant went smoothly until the first job with saved style notes arrived. The log printed two messages: `cannot create the memory store's folder` and `the worker host must make this mount path writable`.

A self-hosted worker for Claude Managed Agents (beta) places each attached memory store in a directory under `/mnt/memory`. The operating-system user that runs the worker therefore needs permission to create directories there, and these messages mean that it lacks it. Create the path and give that user ownership. Here the user happens to be named `lettering`:

```bash
mkdir -p /mnt/memory
chown lettering /mnt/memory
```

macOS is the exception. A Mac host has its own preparation steps, which replace these commands, so the team's designer should follow those if she runs a worker on her laptop.